A veteran supervisor of a busy tenant clinic trusts his experienced students and asks whether he can switch off the warnings attached to the AI's work to make pages shorter.

He cannot. The `cold-start-interview` skill of the legal-clinic plugin, in Anthropic's claude-for-legal repository, writes a block headed "Output safeguards (applied by every skill)" into the plugin config. It requires four elements in every output:

- An AI-assisted label.
- Confidence indicators, where the skill says explicitly when it is uncertain.
- Verification prompts, naming specific things the student should fact-check before relying on the output.
- Ethical reminders calibrated to the task.

The block closes with: "These are not optional and not configurable. They're the baseline." What he can adjust is supervision style. The lighter-touch option adds no further review gates, yet its outputs still carry the standard AI-assisted label and verification prompts.